To change which websites Claude's shell commands can contact in a Cowork task on an individual plan, go to **Settings > Capabilities**. The first control is **Use the internet while making files**. Once it's turned on, an **Allowed websites** entry has a **Manage** button that leads to **Which sites to allow**. Someone on the Free plan sees only **Use the internet while making files**, with no **Allowed websites** alongside it.